# The Public Company module of the corporate-legal cold-start interview

Anthropic's claude-for-legal repository includes a corporate-legal plugin for in-house counsel. Its cold-start-interview skill asks setup questions by practice area and records the answers in a config file called the practice profile. Part 2P, the Public Company module, runs only when that area is active and takes 3–4 minutes.

The module opens with three basic facts: the exchange (NYSE, Nasdaq or other), the fiscal year end, and the filer status (large accelerated, accelerated or non-accelerated). Four governance topics follow.

**Disclosure committee.** The interview asks whether a formal committee exists, who sits on it (CFO, CAO, IR, Legal or others), and whether it meets quarterly before earnings or as needed.

**§16 reporting.** The questions cover who tracks §16 filer transactions (the user, outside counsel, IR or a combination) and the internal target for getting Form 4 filed. The skill notes that the SEC requires 2 business days and that internal targets are often tighter. It also asks whether the insider trading policy requires pre-clearance and who approves it.

**Insider trading policy.** Three questions apply here: when trading windows are open relative to earnings, whether pre-clearance covers all officers and directors or a broader list, and what process governs a blackout exception if one is ever needed.

**Earnings call.** The last topic is legal's role in preparing the call, which may be reviewing scripts, preparing Q&A, something else or no direct role, together with how far in advance counsel is typically involved.

All of these answers go under the `## Public Company` heading in the plugin config.